**`agent.custom_tool_use` without `evaluated_permission` (Managed Agents, Amazon Bedrock, beta)**

An `agent.custom_tool_use` event, which marks the agent's call to a custom tool, can arrive with no `evaluated_permission` field. In that case it shows no permission decision, and the server may have refused the call. The client must hold off running the tool until a `session.status_idle` event lists the call's id in `stop_reason.event_ids`. This rule holds even if that idle event takes a long time to appear or never appears.